**My pipeline keeps Y, U and V in three separate buffers. I believe the Zoom Video SDK on Windows lets me send a video frame that way without packing it first. Can you confirm?**

Confirmed. `IZoomVideoSDKVideoSender`, the interface a virtual video source uses to send frames, has two overloads of `sendVideoFrame` in the Windows API reference of the partner-built Zoom plugin (anthropics/knowledge-work-plugins). One accepts a single frame buffer, and the alternative accepts separate Y, U and V buffers. Each overload also takes width, height, `frameLength` and rotation, and each returns `ZoomVideoSDKErrors`.

```cpp
class IZoomVideoSDKVideoSender {
public:
    virtual ZoomVideoSDKErrors sendVideoFrame(char* frameBuffer,
                                             int width, int height,
                                             int frameLength,
                                             int rotation) = 0;
    // Alternative with Y, U, V planes
    virtual ZoomVideoSDKErrors sendVideoFrame(char* yBuffer, char* uBuffer, char* vBuffer,
                                             int width, int height,
                                             int frameLength,
                                             int rotation) = 0;
};
```